Yesterday's problem is solved, and the developer of a garden center's plant-care assistant wants to resume where he stopped by launching the extra container again. The assistant runs in Claude Enterprise and reaches stock data through an MCP tunnel on Docker Compose. His first attempt at replacing the connect token, which the tunnel client reads at startup, failed at the second tunnel client.

The retry doesn't begin in the middle. After the cause is corrected, the switch starts over at its first step, **Store the new token**, which writes `data/connect-token`. In his case that file holds the old token, which he restored overnight.

That step replaces the stored token, so he first makes sure that his secrets manager holds the old one. Starting a second tunnel client and stopping the old client follow, all in one shell, with the tunnel below its tunnel client limit.